An orchestra's rehearsal-scheduling agent is deployed by a nightly pipeline and occasionally adjusted from the librarian's laptop. One pasted secret in the Terraform files currently serves both.

On the Claude API, the beta Anthropic Terraform provider (`anthropics/anthropic`) has a preferred credential for each setting. The pipeline should use a Workload Identity Federation profile, selected with the `ANTHROPIC_PROFILE` environment variable. The person at the terminal should sign in with the `ant` CLI:

```bash
ant auth login
```

An API key is the last resort, for cases where neither of those works. The pasted secret has to leave the files whichever route is taken: keys and tokens stay out of the provider block, because a saved plan would hold them.

```hcl
provider "anthropic" {
  organization_id = var.organization_id
}
```